**Three things Claude draws on in the Mintlify plugin**

The Mintlify plugin in the Claude plugin marketplace helps Claude build and maintain documentation sites on the Mintlify platform. Its listing describes built-in reference knowledge, a live documentation lookup and a connection to the user's own project. Each serves a different purpose.

| | What it provides | Its role |
|---|---|---|
| Built-in reference knowledge | Component syntax and configuration options | Covers, by the listing's account, every Mintlify component, navigation pattern and configuration setting |
| Live documentation lookup | A connection to Mintlify's published docs | Real-time reference if the built-in knowledge is ever insufficient to complete a task |
| Mintlify's MCP (Model Context Protocol) server | Direct access to the user's project | Lets Claude read and edit the project's content |

The first two concern Mintlify as a platform. The reference knowledge comes with the plugin, while the lookup is a fallback that reaches Mintlify's published documentation when that knowledge falls short of what a task needs.

The third concerns the user's own site: Mintlify's MCP server is the route by which Claude reads that content and changes it directly.

A user who wants to see edits as they are made can start a live editing session by saying "check out my Mintlify project." Claude authenticates, then opens a preview in which changes render in real time.